**Q: I assumed I'd just pass my Anthropic API key as a bearer token on Claude Platform on AWS. How does auth look there?**

The bearer token with `$ANTHROPIC_API_KEY` belongs to the direct Claude API example. The Claude Platform on AWS example for the beta Create a Message endpoint (Messages API) uses AWS SigV4 request signing with AWS credentials instead. In curl it takes three lines:

```bash
--aws-sigv4 "aws:amz:$AWS_REGION:aws-external-anthropic" \
--user "$AWS_ACCESS_KEY_ID:$AWS_SECRET_ACCESS_KEY" \
-H "x-amz-security-token: $AWS_SESSION_TOKEN" \
```

The `--aws-sigv4` option gives the region and the service name `aws-external-anthropic`. The `--user` option supplies the access key ID and the secret access key, joined by a colon. The session token travels in the `x-amz-security-token` header.